# How to make a first Compliance API request with cURL

This procedure fetches the most recent event in an organization's Activity Feed through Anthropic's Compliance API. It applies to organizations that hold a Compliance Access Key or an Admin API key.

**1. Check the key's scope.** The Activity Feed endpoint, `GET /v1/compliance/activities`, is open to any key that carries `read:compliance_activities`.

**2. Build the request.** All Compliance API paths begin with `/v1/compliance/`. Organizations with either key type use the host `https://api.anthropic.com` and put the key in the `x-api-key` header. Each request also takes an `anthropic-version` header, such as `2026-10-21`.

```bash
curl --fail-with-body -sS \
  "https://api.anthropic.com/v1/compliance/activities?limit=1" \
  -H "x-api-key: $ANTHROPIC_COMPLIANCE_ACCESS_KEY" \
  -H "anthropic-version: 2026-10-21"
```

**3. Read the response.** A successful call returns a JSON object with four top-level fields: `data`, `has_more`, `first_id`, and `last_id`. The `data` field is an array of `Activity` records, and with `limit=1` it holds the latest event.

**4. Inspect the record.** One example record has the `type` `claude_chat_created`. It carries an `id`, a `created_at` timestamp, `organization_id`, `organization_uuid`, `claude_chat_id`, and `claude_project_id`. Its `actor` object has the `type` `user_actor` and lists `email_address`, `user_id`, `ip_address`, and `user_agent`.

**5. Plan for the rate limit.** Before turning the call into a recurring job, remember that every `/v1/compliance/*` endpoint draws on one shared limit of 600 requests per minute. The limit is counted per parent organization, which is the top-level container of a Claude Enterprise tenant. A standalone Claude Console organization has no parent, so the limit applies to that organization itself.